A person who completes the `/setup-claude` flow in Claude Cowork does not land in a blank session. The skills, connectors, and slash commands suited to their role are already gathered together, ready for real tasks. The bundle that supplies those three things is called a plugin, and Cowork's setup installs the one that matches the role the person chose.